The Code Review Plugin in Anthropic's claude-plugins-official repository requires `gh`, the GitHub CLI, to be installed and authenticated. If `gh` commands fail, the plugin's README gives three fixes. First, install the GitHub CLI, which on macOS is done with:

```bash
brew install gh
```

Second, authenticate:

```bash
gh auth login
```

Third, verify that the repository has a GitHub remote.